**Every single turn goes continue, `thread_not_found`, replay, and then the same again. Can the Claude SDK thread helper give up on the thread instead of looping like this?**

Yes, through an option set when the helper is created. With message threads (beta on the Claude API), a replay resends the full conversation in a new create request. If the first continue request after it gets `thread_not_found` once more, the API might be unable to store that conversation.

By default the helper keeps replaying each turn. Create it with `unsupported_request_behavior` set to `continue_unthreaded` (Python spelling; TypeScript, Java and PHP name the option `unsupportedRequestBehavior`), and it stops using the `thread` parameter at that point. The same setting lets it carry on without `thread` after a `thread_unsupported_request` error.